**Checking whether a Claude Enterprise MCP tunnel install is supported**

Whether Anthropic supports your MCP tunnel install depends on the release it comes from. The chart has to be at or above the minimum version, and images are supported when they are part of a release in that range. Anthropic announces an increase of this floor in advance of making it. For Claude Enterprise, the floor is Helm chart 3.0.0.